**Q: I'm new to this and was skimming the tools for Hevy in Claude. I think there are three rendering ones, for plans, routines and workouts. Have I got that right?**

That's correct. The Claude plugin for Hevy, the gym workout tracking app, includes three tools whose names start with `render_`:

- `render_hevy_plan`
- `render_hevy_routine`
- `render_hevy_workouts`

Note the exact spelling: the plan and routine tools use the singular, while `render_hevy_workouts` is plural. These three appear last in the list of 13 tools on Hevy's page in the Claude marketplace, after tools such as `get_user_workouts`, `create_hevy_plan` and `search_hevy_exercises`.